Four groups of settings are filled in when defining a Claude Managed Agents agent visually: the model together with its system prompt, the MCP servers, the tools, and the skills. A full-width editor holds the system prompt text. The interface that presents these fields one after another is the Claude Console agent builder, which, like Managed Agents itself, is a beta feature.